**My understanding is that the litigation-legal matter-workspace skill stays inside one matter unless I change a setting. Is that accurate?**

That matches what the skill says about itself. The `matter-workspace` skill in Anthropic's litigation-legal plugin states that it "never reads across matters unless `Cross-matter context` is `on` in the practice-level CLAUDE.md." The practice-level CLAUDE.md is the practice profile stored at `~/.claude/plugins/config/claude-for-legal/litigation-legal/CLAUDE.md`. With that setting anything other than `on`, the skill does not read from one matter's workspace while working in another. Setting `Cross-matter context` to `on` is the one stated exception.